Where fresh work is needed, the head of research agent in The Research Desk workshop app sends out analysts, and it reads the desk's memory as part of that process. Notes on individual companies sit under `/companies/<TICKER>/…`, while memos sit under `/memos/…`. All sessions share this content and it survives from one run to the next, because it is kept in a Claude Managed Agents memory store.